The client-intake skill in Anthropic's claude-for-legal legal-clinic plugin emits a separate handoff block for every deadline an intake surfaces. Its rule is "One block per deadline surfaced. Do not combine." Each block starts with this command:

```
/legal-clinic:deadlines --add
```

The skill notes alongside the rule that every block will route through the pre-add duplicate check in the plugin's deadlines skill. An intake that turns up both a hearing and a cure period therefore produces two blocks.